Holding seats for a show, changing a mobile plan, building a travel itinerary and filling a retail cart are all orders that a consumer-facing agent can assemble after searching, comparing and substituting. On the business side, another agent might answer sales questions, run promotions and campaigns, and manage inventory and pricing. Anthropic's September 2, 2026 guide places both under one term, the commerce agent, because each simplifies buying and selling across an online catalog.